**I've been reading up on the Zoho Analytics plugin for Claude, and I had assumed it talks to AI models through some protocol made just for Zoho. I also figured it was a finished, generally available release. Have I got that right?**

Neither assumption matches the plugin's listing in the Claude marketplace. The Zoho Analytics MCP Server implements the Model Context Protocol, abbreviated MCP. The listing describes MCP as a standardized interface that enables AI models to interact with applications, so the protocol is a general one for applications and isn't specific to Zoho Analytics.

As for release status, the listing gives the server's name as "Zoho Analytics MCP Server (Beta)", which marks it as a Beta release.